An engineer at a customer-support chatbot vendor has been asked to connect a retail client's own cloud bucket this week. She wants a checklist so that she doesn't discover a missing permission halfway through.

On Claude Platform, this is the setup of a customer's own bucket under Enterprise Frontier Safeguards (EFS), a beta feature. She needs to confirm these points first:

* She holds the Organization Admin role.
* The retail client has been onboarded, and Anthropic has approved the client's user profile.
* The vendor's organization has access to EFS.
* The organization also has access to customer-managed keys, but only if the vendor will register the client's encryption key.

These steps apply to Claude Platform; on another platform she would start by checking where EFS is available. An onboarded client whose profile is still unapproved doesn't meet the prerequisite.